Six browser tabs and a half-finished checklist are as far as Beatriz has gotten. She builds a wedding-seating planner on Claude, wants it to use an encryption key from her own Google Cloud project, and would rather have an assistant work through the setup with her.

Claude Code can set up the feature, which is called a customer-managed encryption key (CMEK) with Google Cloud KMS. She enters this prompt in Claude Code:

```text
/claude-api help me configure a customer-managed encryption key with Google Cloud KMS
```

The setup involves creating a Cloud KMS key, giving Anthropic access to it and putting it to use in Claude. The prerequisites still hold: CMEK has to be turned on for her organization, the Compliance API has to be on, and Anthropic must have approved the organization for Access Transparency.